An engineer at a meal-delivery company uses `terraform destroy` to clean up access for a finished project. The contractor disappears from the workspace as expected, but a service account is still present in the organization's default workspace.

The Anthropic Terraform provider behaves this way by design. Destroying `anthropic_workspace_member` takes the user out of the workspace. Destroying `anthropic_workspace_service_account` does the same for a service account in any workspace other than the default one. In the default workspace, the destroy only resets the account's role to `workspace_user`, and the account stays.

Retiring the account itself involves a different resource. Destroying `anthropic_service_account` archives the service account and its service account keys permanently. The engineer should choose that only if nothing needs the account anymore, since the step can't be reversed.